**Groups, roles and permissions as a chain in the Compliance API**

Access in a Claude Enterprise organization can be read as a chain: a group has roles assigned to it, and each role is granted permissions. The Compliance API exposes each link separately.

The chain starts at List Compliance Groups (`GET /v1/compliance/groups`), a paginated list of role-based access control (RBAC) groups and groups provisioned through SCIM (System for Cross-domain Identity Management). Get Compliance Group returns one group by ID, and List Compliance Group Members (`GET /v1/compliance/groups/{group_id}/members`) returns the people in one group. A group ID begins with `rbac_group_`. Its `source_type` is `direct` when someone created it by hand in claude.ai and `scim` when an external identity provider synced it.

The group's `roles` array contains role IDs only. Names come from the roles list of an organization, which needs a Compliance Access Key with `read:compliance_org_data`:

```bash
curl --fail-with-body -sS \
  "https://api.anthropic.com/v1/compliance/organizations/91012d09-e48b-438e-a489-1bebfd8fa6f9/roles" \
  -H "x-api-key: $ANTHROPIC_COMPLIANCE_ACCESS_KEY" \
  -H "anthropic-version: 2026-10-21"
```

Each entry in `data` has an `id` beginning `rbac_role_`, plus `name`, `description`, `created_at` and `updated_at`. Those IDs match the ones in a group's `roles` array. Get Compliance Role retrieves one role by ID. The roles, groups and members lists all accept the `limit` and `page` parameters used by the organization users endpoint.

The last link is List Compliance Role Permissions, which reports what a role is granted at present. Earlier assignments and permission changes are audited in the Activity Feed, filtered on RBAC activity types such as `rbac_role_assigned` and `rbac_role_permission_added`.